User profile creation on the Claude API, `POST /v1/user_profiles`, registers an end customer so that requests can be attributed to it, and it returns an ID prefixed `uprof_`. The call isn't idempotent. Run it a single time per customer and write the ID to your own customer record, where later requests can read it. With a Python SDK client:

```python
profile = client.user_profiles.create(
    name="Example Corp",
    access_type="passthrough",
    external_user_details={"reference_id": "cust-123"},
)
customer_record["user_profile_id"] = profile.id  # your own storage
```

The TypeScript SDK names this method `client.userProfiles.create`.